# API keys and external key configs compared

The Claude API's Organization endpoints manage two resources with "key" in their names: API keys, under `/v1/organizations/api_keys`, and external key configs, under `/v1/organizations/external_keys`. An external key config is owned by the caller's organization and can be validated against the customer's KMS (key management service).

**What they share.** Both have a list endpoint, and both are updated by a POST to the path of the individual resource.

| Action | API key | External key config |
|---|---|---|
| List | `GET /v1/organizations/api_keys` | `GET /v1/organizations/external_keys` |
| Update | `POST /v1/organizations/api_keys/{api_key_id}` | `POST /v1/organizations/external_keys/{external_key_id}` |

The external key update is partial, so any field omitted from the request is left unchanged.

**How they are taken out of use.** An API key can be turned off in two ways. `POST /v1/organizations/api_keys/{api_key_id}/disable` keeps it off until it's enabled again, and `POST /v1/organizations/api_keys/{api_key_id}/enable` turns it back on. `POST /v1/organizations/api_keys/{api_key_id}/revoke` turns it off for good, which can't be undone. An external key config is removed with `DELETE /v1/organizations/external_keys/{external_key_id}`.

**Other external key operations.** `POST /v1/organizations/external_keys` creates a config, and `GET /v1/organizations/external_keys/{external_key_id}` retrieves a single one in the caller's organization by ID. The check against the customer's KMS is made with `POST /v1/organizations/external_keys/{external_key_id}/validate`.